`fallbacks` can't be used everywhere in the Claude API. The field, which enables the server-side fallback beta, makes the SDK raise an error when combined with client-side fallback, so send these requests from a client that has no middleware. Batch processing doesn't accept the field. Token counting doesn't accept it either; count tokens using each model's ID.